Halfway through a robotics lab's weekend hackathon, three teams report the same failure. Their Claude Messages API requests work until they add page retrieval, and then each returns a 400 `invalid_request_error` saying web fetch is not enabled.

The cause is an organization setting, and no change to the tool definition will clear it. An organization admin can turn web fetch off on the Capabilities page of the Claude Console (https://platform.claude.com/settings/capabilities), and while it is off, any Messages API request that includes the tool fails this way. The teams can drop `web_fetch` from `tools` or ask the lab's admin to turn it on. Once web fetch is on, that same page gives the admin a second control: setting allowed or blocked domains, for example to keep the teams on parts suppliers' sites.